What does the second attempt alone cost? A developer of a lecture-transcript summarizer wants that figure for a request that Claude Opus 5.5 declined and Claude Opus 4.8 then answered on the Claude API. Resending a declined request to another model is called fallback, and the retry is charged at the answering model's prices.

Anthropic's worked example gives her a template, with 20,000 uncached input tokens and a 1,000-token answer, in USD:

- Input: 20,000 tokens at $5 per million = $0.10
- Output: 1,000 tokens at $25 per million = $0.025
- Retry total: $0.125

The example assumes that the input comes to the same token count on both models, so she should use her retry's actual count. Any charge for the refusal itself is added on top of the $0.125.